"Everything goes in code, with no clicking around in consoles" is the house rule at a company that makes restaurant reservation software. An engineer setting up Claude Platform on AWS tries to follow it and gets stuck: the provider block asks for a workspace ID, and she has no workspace yet.

The first workspace is the exception to her rule. Before using the Anthropic Terraform provider with `platform = "aws"`, she creates that workspace in the AWS Console and looks up its ID. The ID goes in `workspace_id`, which is a required argument on this platform.

The region follows from the workspace as well. She sets `aws_region` to the AWS region of the workspace she created, even if the rest of her infrastructure runs elsewhere:

```hcl
provider "anthropic" {
  platform       = "aws"
  aws_region     = "us-west-2" # the workspace's AWS region
  aws_account_id = "123456789012"
  workspace_id   = "wrkspc_01AbCdEf23GhIj"
}
```